**Q: Claude Code guesses my shell wrong because my login shell isn't the one I actually work in. Also, can I plug in my own file search for `@` mentions?**

Claude Code 2.0.65, released December 11, 2025, addressed both. For the shell, it added the `CLAUDE_CODE_SHELL` environment variable, which overrides automatic shell detection. Your situation is the one it's useful for: a login shell that differs from the actual working shell.

For file search, the release added the `fileSuggestion` setting, which lets you supply custom commands for `@` file search. The two are configured differently, since `CLAUDE_CODE_SHELL` is an environment variable and `fileSuggestion` is a Claude Code setting.